The callback address for a live pharmacy inventory forecasting app is moving to a new server tonight. Pharmacies already connect their own organizations and pay for their Claude usage, and the on-call engineer fears the edit will freeze new sign-ups while someone at Anthropic approves it.

That freeze happens when a change to a live Linked billing app goes to review: **Who can link** returns to **Test users only** until approval. This company, though, has invoiced billing, so Anthropic invoices it for API usage and it buys no prepaid credits. Its edit saves when the engineer clicks **Save changes** in the Claude Console, and no confirmation, domain check or review follows. With no confirmation prompt to catch a typo, the new redirect URI should be checked before clicking. Linked billing is part of Claude Platform OAuth, currently in beta.